A web developer wants to let a coding agent run shell commands in her project. She is happy for it to look around the machine, but she does not want it changing anything outside the project folder, and she wonders how much she has to list.

Anthropic Sandbox Runtime (srt), a tool that enforces filesystem and network restrictions on processes at the OS level, treats reading and writing differently. Reads follow a deny-then-allow pattern: every read is allowed by default, and she names what to block. Writes follow an allow-only pattern: every write is denied by default, and she names what to open. The `filesystem` block of her `~/.srt-settings.json` can therefore stay short:

```json
{
  "filesystem": {
    "denyRead": [],
    "allowWrite": ["."]
  }
}
```

With nothing denied, reading stays open, and the one allow entry makes the current directory writable. srt is a beta research preview, so configuration formats may evolve.